**Recent errors**, on the settings page for Claude Enterprise Inference hooks, lists failed checks with your AI security server under seven error types, and only some of them feed the circuit breaker that stops enforcement after sustained failures. The four that count are `DlpWebhookTimeoutError`, `DlpWebhookStatusError`, `DlpWebhookResponseError` and `DlpWebhookDisallowedAddressError`. The remaining three, `DlpWebhookTransportError`, `DlpWebhookBlockedError` and `DlpWebhookRelayError`, do not. Shadow mode, where verdicts are returned but a deny blocks nothing, overrides this split: there, no error type counts.